# Delivered documents and working files on the Word path

The `k12-lesson-differentiation` skill, published in Anthropic's `anthropics/k12-teacher-skills` repository on GitHub, turns an existing lesson into tiered versions. Its Word path is the route on which every document reaches the teacher as an editable Word file. No artifact and no Claude Doc is created on this path.

The render script, `scripts/render_all.sh`, produces more than the teacher sees. One run writes two kinds of file into the output directory, `$OUTPUT_DIR`:

| Kind | Files | Shown to the teacher? |
|---|---|---|
| Word documents | `teacher_plan.docx`, `worksheet_group_a.docx`, `worksheet_group_b.docx`, `worksheet_group_c.docx` | Yes |
| Working files | `.html` files and `differentiation.json` | No |

Two instructions follow from this split. The first concerns what Claude says. In its prose, the only format word it uses is "Word document", and it never links to or names the `.html` files that the render command writes beside the Word documents.

The second concerns what Claude keeps. Although the teacher only sees the Word documents, the working files must not be removed. Claude is told to render straight into `$OUTPUT_DIR` and to leave everything the script writes where it is. Later revision turns re-render the documents from those working files, so they still have a job after the first delivery.